**Q: I'm building my own MCP client and tools already work. What do I actually get by adding prompt support?**

Prompt support gives a Model Context Protocol (MCP) client two abilities. It can ask the connected MCP server for a list of every prompt that server offers, and it can retrieve one specific prompt with its variables already filled in. A prompt here is a set of user and assistant messages defined on the server. In the Python client built in Claude Academy's Introduction to Model Context Protocol course, these abilities map to two methods: `list_prompts` for discovery and `get_prompt` for fetching a prompt with arguments. That course treats prompt functionality as the final step in building the client.